Domain entry deletion in the Claude Tag API (beta, Claude Enterprise organizations only) can widen Claude's network access whether the removed entry was an allow or a block. The environment, meaning the sandbox Claude works in, might permit requests that the entry had been stopping. Allow entries stop requests too: when one names a host and allows only some methods or paths, Agent Proxy, Claude Tag's network layer, refuses unmatched requests to that host.